In the Anthropic Python SDK, `rbac_roles.permissions.list` takes a role ID and a `limit`, and returns the permissions of that Claude Enterprise custom role. The call requires the `read:members` scope.

```python
client = anthropic.Anthropic()

for permission in client.beta.organization.rbac_roles.permissions.list(
    "rbac_role_01CdEfGhIjKlMnOpQrStUv", limit=20
):
    print(permission.action)
```

The loop prints the `action` of each row, which is what the role is granted on a resource. Rows for features that the organization does not have enabled are omitted, so a page can hold fewer than `limit` rows even though `has_more` is `true`.